# Cross-account Bedrock access in the Claude apps gateway

The Claude apps gateway can send inference to Amazon Bedrock in an AWS account other than its own. With `assume_role` on a Bedrock upstream, the gateway uses its own AWS identity only to call `sts:AssumeRole` on a named role. STS returns one-hour credentials, which sign every Bedrock request from that upstream, so no long-lived access key crosses accounts.

```yaml
upstreams:
  - name: bedrock-isolated
    provider: bedrock
    region: us-east-1
    auth: {}                           # the gateway's own role: it only calls STS
    assume_role:
      role_arn: arn:aws:iam::222222222222:role/claude-gateway-bedrock
      external_id: ${BEDROCK_ROLE_EXTERNAL_ID}
```

The role's trust policy names the gateway's principal, such as its IRSA or ECS task role:

```json
{
  "Version": "2012-10-17",
  "Statement": [{
    "Effect": "Allow",
    "Principal": { "AWS": "arn:aws:iam::111111111111:role/claude-gateway" },
    "Action": "sts:AssumeRole",
    "Condition": { "StringEquals": { "sts:ExternalId": "your-external-id" } }
  }]
}
```

The `Condition` pairs with the optional `external_id`, which the gateway sends on each `sts:AssumeRole` call. Set the key when the trust policy requires it, quote an all-digit value, and drop the `Condition` when no `external_id` is set. The gateway's principal needs `sts:AssumeRole` on the role and no Bedrock permission of its own.

A second optional key, `session_name`, takes `email` or `sub` and gives every developer their own session. Without it, all requests share a session named `claude-apps-gateway`.

Two conditions stop the gateway from starting. A version earlier than Claude Code v2.1.281 refuses to start when it finds the key. And because `assume_role` needs SigV4 source credentials, the gateway refuses to start when it is set beside `aws_bearer_token`.